When someone wants an edited MP4 made from their own video, the Video Editor AI plugin in the Claude marketplace has two skills for the request. The instruction they give Claude reads: "create the finished file with MegaScenes and give them its file link." That wording is shared by both skills, which are named library-video-edit and library-video-edit-megascenes.